Three teams at a grocery-delivery company try on the same morning to connect their Azure services to Claude, and all are refused a token with "resource not found in tenant". Two see `AADSTS50001` and one sees `AADSTS500011`.

The cause is shared. Workload Identity Federation (WIF) for the Claude API begins with a token from Microsoft Entra ID, and Entra issues a token only when the requested audience exists in the tenant as an app registration with a service principal. The two codes report that same gap from different places: `AADSTS50001` comes from the managed identity endpoints, and `AADSTS500011` comes from the Entra token endpoint.

One fix serves all three teams. Someone creates a single app registration, with its service principal, to represent the Claude API audience. Every workload in the tenant can then request tokens for it, so separate registrations per team are unnecessary.